ServiceNow is a connector listed in the Claude marketplace under the summary line "Trigger, automate, and orchestrate enterprise workflows." It links Claude directly to ServiceNow, and the connection runs via ServiceNow Action Fabric. A person who adds the connector reaches ServiceNow from inside Claude and can start, automate and coordinate enterprise workflows from there.